**Less than 10 GB free on the application-data disk**

Once free space drops below 10 GB on the disk where Claude Desktop on third-party (3P) keeps its application-data directory, the app alerts the user and offers a **Manage storage** button. That button leads to the **Storage** window for freeing disk space. No configuration key lets an administrator hide that window, and none hides the alert itself, which is titled **Low disk space**.